**Tools and permission modes in the Claude Agent SDK**

Tools and permission modes are two key concepts in the Claude Agent SDK, for both Python and TypeScript. Tools, such as `Read`, `Edit` and `Bash`, control what an agent can do. Permission modes control how much human oversight you want over that work. One example is `acceptEdits`, a mode that auto-approves file edits. The mode is set with `permission_mode` in Python or `permissionMode` in TypeScript.